Client View and Component View are the two web integration options of the Zoom Meeting SDK, as described in the Zoom plugin for Claude in Anthropic's knowledge-work-plugins repository. Client View comes from the CDN and uses the `ZoomMtg.*` callback style. Component View comes from npm, has promise-based APIs, and uses this call:

```
ZoomMtgEmbedded.createClient()
```

The plugin's Meeting SDK reference treats confusion between the two views as a recurring developer topic.